**`created_at`, `updated_at` and `badge_issued_at` on an Academy Enrollment**

`created_at`, `updated_at` and `badge_issued_at` are RFC 3339 timestamps, such as `2026-12-08T18:04:10Z`, on the Academy Enrollment objects that track progress in Claude Academy courses. `created_at` is when the member first enrolled. `badge_issued_at` is when the badge for the course was issued, and it is null while the member has no badge. The Claude API returns them from `GET /v1/organizations/academy/enrollments`, which needs an Admin API key with `read:academy` and serves Claude Enterprise organizations only, not Claude Platform (Claude Console) organizations or those with HIPAA readiness enabled.